**Worked example: reading the cap on a Claude organization spend limit**

Suppose an organization billed in US dollars has an `organization` spend limit in the Claude platform's organization API. Some fields of its `SpendLimit` object, which represents a configured cap on metered spend, look like this:

```json
{
  "amount": "50000",
  "currency": "USD",
  "period": "monthly",
  "is_enabled": false
}
```

**Converting the amount.** The value "50000" is a string holding a non-negative integer in the minor unit of `currency`. Cents are the minor unit for USD, which makes this cap $500.00.

**Applying the period.** A limit resets over the window named in `period`, and `amount` caps spend within each such window. Here the cap is $500.00 per monthly period. The other `SpendLimitPeriod` values are `"daily"` and `"weekly"`.

**Reading the enabled flag.** On an `organization` limit, the read-only `is_enabled` field is `false` when extra usage is switched off for the organization. The "50000" is kept, and it applies again once extra usage is switched back on. Every other kind of limit always reports `true`.

**Handling a missing number.** Had `amount` been `null`, it would mean that no numeric cap is configured at this scope. Whether a limit applies is then answered by the effective report:

```
GET /v1/organizations/spend_limits/effective
```

That endpoint lists each member's effective spend limit together with period-to-date spend, and a `SpendSummary` object is its per-member row.